To search the live web, read pages and look up companies from within Claude, one option in the Claude marketplace is a plugin built by Oxylabs. It is called Oxylabs Web API, the same name as the API that carries out the searches, page reads and company lookups behind it.